**Q: Funny thing: I started a cloud session on my repo in Claude Code on the web and the branch got a name made of random words instead of something about my task. Did I break a setting?**

That matches a change listed in the Claude Code 2.1.334 changelog. New cloud sessions on a repository in Claude Code on the web now start without waiting for a descriptive branch name. If a descriptive name is not ready when the session starts, the branch gets a random-word name instead. The random words mean that no descriptive name was ready in time and the session went ahead without one.